# Two general fields in MCP: `_meta` and `icons`

The Model Context Protocol (MCP) specification, revision 2026-07-28, defines general fields that appear across many parts of the protocol. Two of them carry descriptive information: `_meta` holds metadata about an interaction, and `icons` holds visual identifiers.

**`_meta`.** Besides protocol fields such as the protocol version, `_meta` can carry OpenTelemetry trace context. A client that wants to propagate a trace on a `tools/call` request adds a `traceparent` key inside `params._meta`, beside the `io.modelcontextprotocol/*` keys. In a non-normative example, the `params` object looks like this:

```json
{
  "name": "get_weather",
  "arguments": { "location": "New York" },
  "_meta": {
    "io.modelcontextprotocol/protocolVersion": "2026-07-28",
    "io.modelcontextprotocol/clientInfo": { "name": "ExampleClient", "version": "1.0.0" },
    "io.modelcontextprotocol/clientCapabilities": {},
    "traceparent": "00-0af7651916cd43dd8448eb211c80319c-00f067aa0ba902b7-01"
  }
}
```

The `traceparent` key has no prefix. Together with `tracestate` and `baggage`, it is reserved for trace propagation as an exception to the prefix requirement.

**`icons`.** This property gives servers one standard way to publish images for what they offer, so that a user interface has visual context and people can find available functionality more easily. Its value is an array of `Icon` objects. Only `src`, the URI of the image, is required. The other three fields are optional: `mimeType` helps when the type reported by the server is missing or generic, `sizes` lists the image's sizes, and `theme` states a `light` or `dark` preference for the icon background.

Four kinds of object accept icons. On an `Implementation`, the icon identifies the MCP server or client itself. On a `Tool`, it represents what the tool does. On a `Prompt`, it is displayed alongside the prompt template. On a `Resource`, it signals the type of resource.